**Q: Enterprise admin. No Excel add-in activity shows up in our audit logs. Misconfigured? And does the Compliance API miss it too?**

Nothing is misconfigured: Claude for Excel activity is not included in Enterprise audit logs. The Compliance API is a different case, because Enterprise audit logs and the Compliance API are separate features.

For Enterprise organizations that have the Compliance API enabled, Claude for Excel sessions are included in it. This coverage requires no additional setup, and the same Compliance Access Keys apply. If your organization has it enabled, look for Excel sessions through the Compliance API instead of the audit logs.